**Summing both objects does not guarantee the old connector total**

Adding the two halves of a user's connector counts could give a higher or lower figure than before, once the November 20, 2026 session rule reached their chats. In most chats, connector use followed messages, landing in one object until a session started and in another afterward. Those objects are `chat_cowork_unified_metrics.chat` and `chat_cowork_unified_metrics.sessions` in List User Activity (Claude Enterprise Analytics API). The affected fields were `connectors_used_count` and `distinct_connectors_used_count`, along with `message_count`, which could move either way in each object.